Reviewers who want to attach their own notes or tracking values to an Enterprise Frontier Safeguards (EFS) Safety Case answer on Amazon Bedrock can't add them as new JSON fields, because a response carrying unlisted fields gets dropped. The file, saved in the bucket as `review-responses/CASE_ID.json` after automated review flags possible misuse, is limited to six fields. They are the schema version, the Case's ID, a submission timestamp, the determination, the policy categories and the verdicts:

```json
{
  "schema_version": 1,
  "case_id": "<id from the Case file>",
  "submitted_at": "2026-12-17T19:12:40Z",
  "determination": "no_violation",
  "policy_categories": [],
  "verdicts": []
}
```